**Context management in the Claude Code Level 1 workshop: what's covered?**

Two things. In the "manage your context" step of Anthropic's "Claude Code, Level 1: From Ticket to Pull Request", attendees first see what fills the context window. They also pick the right model and effort for the work. The step is listed second of five, after setting up a CLAUDE.md with the team's standards and before agreeing on the change in plan mode. Anthropic counts managing context among the habits that it says make Claude Code work on any codebase.